Customer expectations around real-time visibility and channel integration have been shaped by Amazon and other digital-native retailers, while many retailers still run decades-old inventory systems. If a point-of-sale system refreshes inventory only in a nightly batch, the retailer has trouble supporting buy-online-pickup-in-store or showing stock levels in real time. Anthropic describes this gap in retail in its Code Modernization Playbook.